`/setup-vertex` and `/setup-bedrock` are Claude Code setup commands that received three improvements in version 2.1.111. They show the actual `settings.json` path when `CLAUDE_CONFIG_DIR` is set. On a re-run, they seed model candidates from existing pins. They also offer a "with 1M context" option for models that support it.